**Q: I'm new to Claude Code and the customization options blur together. In a nutshell, what is each one for?**

A: Anthropic's June 18, 2026 article on steering Claude Code gives each method a purpose:

- CLAUDE.md files hold always-on project context.
- Rules hold hard constraints.
- Skills hold reusable procedures.
- Subagents take on delegated work.
- Hooks provide deterministic automation.
- Output styles and system-prompt appends make global changes.

That makes seven methods, since output styles and appending the system prompt count separately even though they share a purpose. As an illustration, build commands would go in CLAUDE.md, a release checklist in a skill, and running a linter in a hook.